**Why a tool labeled read-only can still write files**

Suppose a custom tool built with the Claude Agent SDK writes a file to disk even though its definition says it does not modify its environment. The write goes through, because the label in question, `readOnlyHint: true`, is a tool annotation. Annotations are metadata about behavior, and the SDK does not enforce them against the handler code. It falls to the developer, in TypeScript or Python, to make every annotation match what the handler really does.